**commerce-agents example verticals: folder layout and ports?**

The anthropics/commerce-agents repository has four vertical examples, and every `examples/<vertical>/` folder has the same four subfolders: `api/`, `data/`, `storefront-web/` and `merchant-web/`. The examples use three port ranges, 8000-8003, 3000-3003 and 3100-3103. What the verticals' APIs and web apps have in common is kept in two shared folders, `examples/demo_common/` and `examples/web-shared/`. The `examples/` directory itself is the npm workspace, shared by the eight web apps, so one command run from the repository root installs for all of them:

```bash
(cd examples && npm ci)
```